A technical writer documenting her company's video integration meets the string `meeting:read:meeting:user` and has to explain to readers why "meeting" appears twice.

It is a Zoom Granular OAuth scope, the newer and more specific kind of permission string. The Zoom plugin's OAuth skill in Anthropic's knowledge-work-plugins repository gives the format:

```
{service}:{action}:{data_claim}:{access_level}
```

The service is the API category, such as meeting, user or recording. The action is the operation, such as read, write or delete. The data_claim is the specific data type, such as meeting, participant or invite_links. The access_level is the scope of access, such as user, admin or account.

In her string the first "meeting" is the API category and the second is the data type. With `read` as the action and `user` as the access level, it reads the user's own meetings.